**`base64.standard_b64encode` for preparing a PDF in Python**

`base64.standard_b64encode` is the Python function used to encode a PDF's bytes before the file is sent to Claude through the Claude API. The file is opened in binary mode with `"rb"`, its contents are read and passed to the function, and `.decode("utf-8")` turns the encoded result into a string. That string, stored here as `file_bytes`, becomes the `data` value of the document content block.

```python
import base64

with open("earth.pdf", "rb") as f:
    file_bytes = base64.standard_b64encode(f.read()).decode("utf-8")
```